Three people have now confirmed, character by character, that a locksmith dispatch service has the right workspace ID in its settings. Its Rust backend still receives a 403 from Claude, and only since it began running under a newly created AWS role.

The backend builds its client with `anthropic::platforms::aws::Client::from_env()?` for Claude Platform on AWS, where AWS IAM controls access. A 403 shows that the request did reach the server. It also shows that a region and workspace ID were present, since a missing one throws at client construction with nothing sent.

Two causes are worth checking after a 403: a wrong `workspace_id`, and a missing IAM action on the principal, meaning the AWS identity making the call. The first has been eliminated, so the new role is the suspect. Review the IAM actions granted to that role and add the one it lacks.